A lab technician named Devon signed out of his code editor's Claude account on a shared workstation before lunch. When he returns, his analysis script session is still open, but its remote connection is off and this line is showing:

```text
Remote Control stopped — the app running this session is signed out of Claude. Sign in there, then turn Remote Control back on
```

Claude Code sends this message when the app hosting the session, either an IDE or the Claude desktop app, reports that it is signed out. A hosted session takes its login token from that app, so the app is where Devon has to act. He signs in to the app again, and then he turns Remote Control back on in the app. The local Claude Code session keeps running in the meantime, without Remote Control.